After a safety classifier halts a streamed Claude response, an app can be left with partial text on screen and a declined turn in its conversation history. The partial text should give way to a message, and the declined turn should be taken out of the history. Both cleanup steps are triggered by inspecting the stop reason at the end of the stream and finding that it marks a streaming refusal.